One client of a translation agency wants a single batch of brochures handled with unusual instructions. The agency's developer already has a Claude agent set up for everyday jobs and is about to build a near-duplicate for this one run.

Under the Claude Managed Agents beta `managed-agents-2026-04-01`, an agent's `model`, `system` (its system prompt) and `tools` are top-level fields on `POST /v1/agents`. The everyday settings belong there, in fields like these:

```json
{
  "name": "Brochure Translator",
  "model": "claude-opus-5-6",
  "system": "You translate marketing brochures.",
  "tools": [
    {
      "type": "agent_toolset_20260401",
      "default_config": { "permission_policy": { "type": "auto" } },
      "configs": [
        { "name": "web_fetch", "enabled": false },
        { "name": "web_search", "enabled": false }
      ]
    }
  ]
}
```

For the odd batch, a session can override those three fields by using the `agent_with_overrides` form of its `agent` field. The override applies to that session only, and the agent must still be created first. The `auto` policy shown can pause a tool call for approval; unattended runs should answer `deny`.